**Can a new tunnel release go straight to the deploy commands?**

No. A new release of the Claude Enterprise MCP tunnel has to be verified and prepared before it is deployed, so the deploy commands are the second stage. An operator who runs the tunnel with Helm, for example, does not begin with `helm upgrade`. The starting point is "Upgrade to a new release", which performs the verification and preparation and then sends the operator to the normal steps for applying a change to the running tunnel.